To get an agent into the session that a customer has opened, the typical flow relies on a PIN. Starting the session is the customer's step, and it gives the customer the PIN; joining is the agent's step, and it is done with that PIN. The Zoom plugin, a partner-built Claude plugin in Anthropic's knowledge-work-plugins repository, gives this customer-first order in its cobrowse-sdk skill as part of the typical Zoom Cobrowse SDK session lifecycle.